An entertainment company with its own ticket-shopping agent already running can borrow selectively from Claude for commerce, the open-source blueprint for shopping and merchant agents. The blueprint's Claude Code plugin can map the existing agent, set it beside the reference for comparison, and convert whichever parts the company's developers choose. The team decides the scope of that conversion. The plugin command for this situation is `/review-commerce-agent`.